If you try to connect an app to Claude and see no way to create an account with it on the spot, check four causes. You may be on Claude Mobile rather than the web or Claude Desktop, belong to an Enterprise organization, face an app that wants a setup detail like a region first, or have the app in your connectors list already, perhaps half-connected (remove it, then reconnect). Some apps simply don't offer it. As a fallback, try "Sign in with Claude" on the app's login page if present. The missing beta option is labeled "No account needed" or "Continue with Claude."